**Q: How do I choose which Claude Code version ends up in my self-hosted runner image? Sometimes I want it current, sometimes frozen.**

With a Dockerfile that takes a `CLAUDE_CODE_VERSION` build argument, this builds on the current stable release:

```bash
docker build \
  --build-arg CLAUDE_CODE_VERSION="$(curl -fsSL https://downloads.claude.ai/claude-code-releases/stable)" \
  -t <your-registry>/claude-runner:latest .
```

The `curl` lookup returns the stable release number, so rerunning the command after a new stable release rebuilds the download layer with the newer binary. For reproducible builds, pass a version number directly as `CLAUDE_CODE_VERSION`. When you need something newer than the stable channel, such as a release that a newly launched model requires, change `stable` to `latest` in the URL. Self-hosted environments are in public beta on Team and Enterprise plans.